**Q: Our help desk got a screenshot of a blocked upload showing only a vague error. We wrote a careful explanation in the server's response. Where did it go?**

That can happen. When your AI security server denies an upload through file checks (beta, Claude Enterprise, claude.ai), the member usually sees your server's `deny_reason` followed by your organization's custom blocked prompt message. Some screens and older versions of the apps can show a general error instead, or no text at all.

A refused file isn't sent. The member might also need to remove the attachment before they can send the text that they typed, which is a useful first suggestion for a help desk handling someone whose message seems stuck.